On a hectic reorganization day, Fatima's script for updating her company's accepted network addresses returns `409`. Her code treats every `409` as "someone edited the list before me" and pages her.

The Claude API's Replace IP Allowlist endpoint, `POST /v1/organizations/ip_allowlist`, has two different 409 codes, found in `error.details.error_code`. Fatima's is `ip_allowlist_busy`: other changes to the organization were in progress, so nothing was saved, and the request should be repeated. The other code, `ip_allowlist_version_mismatch`, means the list changed after it was read and must be read again.

If her script uses an SDK, which can retry by itself, an error can follow an attempt that applied, so it should wait a few seconds and read the list before retrying. The IP Allowlist API is in beta for Claude Enterprise and Claude Console organizations and needs `anthropic-beta: admin-ip-allowlist-2026-10-22`.